**Q: Input vs. output tokens in Claude Code: what's the ratio, and has it shifted?**

It has shifted toward input. Anthropic's aggregate Claude Code data from March to September 2026 showed the input-to-output token ratio moving from 189:1 to 324:1. By the end of the period, then, Claude was reading about 324 tokens for every token it wrote, compared with 189 at the start. Context per request, the material sent to the model with each call, grew 2.6x over the same months. Anthropic summed up the trend as "Claude reads more tokens."